**New to this: can the Rally plugin help with messages to participants?**

Yes. The Rally MCP plugin, Rally's MCP server as listed in the Claude marketplace, includes four messaging tools. They are `draft_message`, `edit_study_message_template`, `cancel_message_campaign` and `get_participant_email_activity`. As the names indicate, they cover drafting a message, editing a study's message template, cancelling a message campaign, and retrieving a participant's email activity. An assistant connected through the plugin uses these within your existing Rally permissions, since the listing says it sees only what your account is authorized to view.